Ravi compares staging and production copies of a remote Model Context Protocol (MCP) server in two terminal windows. He begins a login in each at the same moment, and the second one fails with `EADDRINUSE`.

The MCP Inspector's command-line client (CLI) and terminal interface (TUI) share one default OAuth callback, `http://127.0.0.1:6276/oauth/callback`, and only one process can hold that port at a time, so a second concurrent flow fails. One fix is a different fixed port per instance, set with `--callback-url` or `MCP_OAUTH_CALLBACK_URL` and matching the registration exactly. The other is port `0`, which requests an ephemeral port assigned by the operating system:

```bash
export MCP_OAUTH_CALLBACK_URL=http://127.0.0.1:0/oauth/callback
```

Port `0` is an option only when the authorization server supports dynamic redirect-URI registration. If Ravi's server lacks that support, fixed ports are the route.